**The Pipe17 Connector for Claude: What It Reaches and on Whose Behalf**

Pipe17 is described in its Claude marketplace listing as "the connected OMS for brands and 3PLs." An OMS is an order management system, and a 3PL is a third-party logistics provider. The Pipe17 connector gives Claude access to this platform, and the listing sums up its purpose in one line: "Search, analyze and act on orders, inventory and fulfillments in Pipe17."

What Claude can read is the content of the user's Pipe17 account. The listing names eleven kinds of records: orders, shipments, fulfillments, inventory, products, customers, locations, integrations, routing rules, automations and exceptions. This data comes from outside systems that the user has connected to Pipe17, namely sales channels, ERPs (enterprise resource planning systems), warehouses and 3PLs.

Access follows the person who signs in. A user authenticates with a Pipe17 account, and that account reaches every organization the user belongs to. According to the listing, Claude then acts as that Pipe17 user and sees only what the user can see. Someone who belongs to three organizations in Pipe17 reaches all three through the same sign-in, while records hidden from that person are also hidden from Claude.

One further control sits at the level of the organization. Admins can turn off MCP (Model Context Protocol) access for an organization, and they make that change in Pipe17.